# Five misconceptions about Claude's orchestration mode example

In Anthropic's Python SDK example for the Claude API, an orchestrator (the main agent loop, on `claude-opus-5-6`) calls a custom `Workflow` tool that runs subtasks as parallel subagents. Several reasonable guesses about it are wrong.

**"A subagent can launch a workflow of its own."** It cannot. `run_subagent(model, prompt)` passes `tools=[BASH_TOOL, REPORT_TOOL]`, meaning the bash tool and a `report_findings` tool. `Workflow` is absent. Each subagent also has its own system prompt and begins with a single message:

```python
messages = [{"role": "user", "content": prompt}]
```

**"Subagents run at a cheaper effort level."** They inherit the main loop's level. Every `client.messages.stream` call sets `output_config={"effort": EFFORT}`, where `EFFORT` is `"xhigh"`, along with `max_tokens=64000`. The loop reads the finished response with `stream.get_final_message()`.

**"A paused turn needs a 'please continue' message."** No user message is added:

```python
messages.append({"role": "assistant", "content": response.content})
if response.stop_reason == "pause_turn":
    continue
```

The next request goes out with the assistant content appended. The pause is not free, because it consumes one of the `MAX_SUBAGENT_TURNS` iterations.

**"The journal removes duplicate subtasks from a batch."** The journal, a local JSON file of completed results, deduplicates across runs only, and not inside one fan-out wave. Its job is resumption: after an interruption, a rerun recomputes just the subtasks that never finished. Removing the file resets everything.

**"Verifiers give results the benefit of the doubt."** Verifiers are subagents that check earlier results, and their prompt sets the opposite default. Each one must re-derive the claims from the underlying code or command output instead of trusting the result, and uncertainty is to be reported as refuted.